Can a keep-last window on the client coexist with preserved thinking on the Claude API? Not without the `compact-2026-09-04` beta. Cutting whole turns from the front, as the Python slice `messages[-N:]` does, alters the history that replayed `thinking` blocks are verified against. Under the beta, on-demand compaction retains the thinking, but the old turns must be summarized and not merely discarded. The `prefix_diff.py` script prints `messages[0..k] removed` for this case, which has kind `blocks_removed` and the pattern `rolling_truncation`.